**Tolerant parsing of `partial_json`: what it hides**

The parser that the Python and TypeScript Claude SDKs apply to `partial_json`, the streamed fragments of a tool's input, is tolerant by design of incomplete JSON. With `eager_input_streaming: true`, where the API does not validate the input first, that tolerance can mask real defects. An unescaped quote inside a string value closes the string early, and trailing garbage is discarded. The frequent result is a silently truncated object and no error. Code therefore cannot treat the absence of an exception as proof that the input is intact.